Word (.docx) files and PDF documents can both be checked for accessibility problems with Accessfy from Claude, and repair is listed for Word files. Users of the Accessfy Accessibility Checker – WCAG 2.2 plugin, found in the Claude marketplace, reach this document check through one of the plugin's five slash commands:

```
/doc
```